Testing and documentation workflows were the next areas targeted for new AI features once a Claude-powered tool for requesting client documents was live at a large US accounting firm. Anthropic's customer case study reported that this work was under way when it was written. The group doing it was the AI lab at Armanino.